"It failed, status 400" is all that the logs of a veterinary clinic chain's back-office app say about a broken call, and the developer has nothing useful to put in a support ticket. The app calls Claude Platform's Compliance API, whose errors follow the standard Claude API format, so more detail is available. A failed call has three parts: a non-2xx status code, a `request-id` response header, and a JSON body whose `error` object contains `type` and `message`. Logging all of them makes the failure traceable, and the `request-id` value belongs in any escalation to support. In Python, with `response` from the `requests` library:

```python
error = response.json()["error"]
print(
    response.status_code,
    response.headers.get("request-id"),
    error["type"],
    error["message"],
)
```